Priya maintains a shopping assistant for a furniture retailer. Its usage logs show that no request reads anything back from the prompt cache, and each turn is slower and costlier than she expected. She wants guidance on how the prompt should be put together.

The commerce-prompt-caching skill in the commerce-builder Claude Code plugin, from the anthropics/commerce-agents GitHub repository, is written for this case. It loads when someone writes or reviews a commerce agent's prompt assembly, when cache reads are zero, or when a turn's latency or cost is the question. It covers the reference agents' cache-stable request assembly: the split between static system text and per-request context, the fixed tool list, the rolling conversation breakpoint, which config fields are prompt bytes, and verification.

```bash
claude plugin marketplace add anthropics/commerce-agents
claude plugin install commerce-builder@claude-commerce-agents
```

The plugin's skills load when a conversation matches their description.